Is adding a system instruction in the middle of a Claude Messages API conversation eligible for zero data retention? Yes, with a qualification: restrictions apply to the models that Anthropic designates as Covered Models. The instruction is sent as a message whose `role` is `"system"`, placed in the `messages` array where it starts to apply, instead of in the top-level `system` field. This feature, mid-conversation system messages, is therefore recorded as eligible for zero data retention (ZDR) subject to those restrictions.